**Q: When the clinical-note-extract skill finds a clear answer in a note, how does it fill in the value? Does it standardize units, say pounds to kilograms?**

A: It does not convert units. In this skill from Anthropic's anthropics/healthcare repository, once there are one or more clear candidates for a schema variable, an entry is emitted for the best one, or for each of them if the field is `multivalued`. The `value` is what the note states, with light handling only: a number is parsed, a date is kept at the precision the note gives, and a string is trimmed. Claude is told not to extrapolate precision and not to convert units, so a weight written in pounds stays in pounds.